**Q: Full list of tools in the GLG plugin for Claude?**

The GLG plugin, which connects Claude to GLG's expert network, lists 13 tools on its Claude marketplace page. In the order shown there, they are:

1. Download Call Transcript
2. Download Library Transcript
3. RSVP to Event
4. Expert Profile
5. Search Experts
6. Get Call Transcript
7. Library Event Details
8. Library Transcript
9. My Calls
10. Search Library
11. My Projects
12. Search My Calls
13. My Account

Three of the 13 are search tools (Search Experts, Search Library and Search My Calls), and two are download tools (Download Call Transcript and Download Library Transcript).